The curator of a community plugin directory realizes that entries accepted months ago have not been reviewed since, because her CI looks only at what each pull request changes. She would like everything rechecked overnight.

By default, the `scan-plugins` GitHub Action in anthropics/claude-plugins-community targets only external marketplace entries that changed versus its `base-ref`. The `scan-all-external` input alters that. It defaults to `false`, and its README describes it as a "nightly full-sweep mode". Set to true, it makes the action scan all external entries rather than only the changed ones.

```yaml
      - uses: anthropics/claude-plugins-community/.github/actions/scan-plugins@<PINNED-SHA>
        with:
          anthropic-api-key: ${{ secrets.ANTHROPIC_API_KEY }}
          scan-all-external: true
```

She adds this input to the workflow that she runs nightly and leaves it at the default for pull requests, where the changed entries are the ones that need review.